Ingrid coordinates operations at a property management firm and has about forty procedures she'd like her AI agent to know, from lease renewals to maintenance requests. She has been rationing them, worried that so much text would fill up the agent's context, the material it holds while working.

With Agent Skills she doesn't need to ration. A skill's full instructions load only when a task calls for them, so an agent can keep many skills on hand with only a small context footprint. At startup the agent takes in just each skill's name and description.

Ingrid makes each procedure its own skill, a folder with a `SKILL.md` file containing a `name`, a `description` and instructions. The agent begins with forty names and descriptions, and it reads the lease renewal instructions in full only when a task matches that skill's description.